**Two newer Claude Code toggles showed up, cloud sessions and remote control. Did my developers lose those until I enable them?**

Their access hasn't changed. On Claude Enterprise plans, custom roles that already granted Claude Code have both Claude Code cloud sessions and Claude Code remote control turned on. The first lets users run Claude Code sessions in the cloud. The second lets them control sessions running on their own computer from claude.ai/code or Claude Mobile.

To restrict either one, open the role's Capabilities tab and turn it off under Claude Code. Remote control requires cloud sessions, so with cloud sessions off, users also can't use remote control or start fixes in Claude Security.